**`model_request_failed_error` in existing sessions**

`model_request_failed_error` is the type of the `session.error` event that a Claude Managed Agents (beta) session reports when its agent's model has been retired. Each new turn in that session fails this way. An existing session can't change its model, so the solution is to update the agent to a supported model and create a new session with the updated agent.